Structured outputs is a Claude Platform feature that constrains the shape of Claude's reply. The developer includes a JSON schema in the request, and Claude's response then follows that schema. For example, a schema with the string fields `name` and `email` and the boolean field `demo_requested` yields a JSON object with those fields when Claude extracts details from an email. The feature's status is stable.